**`{"type": "allow"}` and what it can't open for Claude Tag**

`{"type": "allow"}` is the `action` that makes a domain entry in a Claude Tag Bundle an allow entry. In an environment that Anthropic hosts, three kinds of access stay out of its reach. It can't give Claude access to HTTPS on a port other than 443, to a non-HTTP protocol such as SSH, or to a private network address. Allow entries are managed with the Claude Tag API, a beta restricted to Claude Enterprise organizations.